# One overnight job, several kinds of Claude request

An evaluation team has test cases of different shapes: some include pictures for vision, some replay multi-turn conversations, some carry system messages, and some turn on extended thinking. Building a separate submission for each shape is unnecessary. All of them can share one batch, because the system treats every request in a batch independently. On Claude Platform, that batch is a Message Batch, the group of Messages requests processed asynchronously by the Message Batches API.